**Q: I've managed people for fifteen years. Clear roles, shared goals, trust: isn't this just ordinary management advice with "AI" stuck on it?**

Partly, and Claude Academy's course "Building Effective Human-Agent Teams" says so openly. Clear roles, a written north star (the team's stated goal), the right information access and trust all support teams that have no AI agents at all.

The difference is one of stakes. Adding agents to a team makes those four things even more important than they already were. Human-agent teams tend to complete tasks at a higher rate, so misalignment and errors cost more. The practices are familiar to an experienced manager, but a team that includes agents has more to lose by skipping them.